**Q: Page load time and error rate look like drill-down numbers rather than headline health metrics. Is that how the metrics-review skill treats them?**

Yes. The metrics-review skill in Anthropic's product-management plugin places page load time, error rate and API latency among its L2, or diagnostic, metrics. L2 metrics are detailed measures used to investigate changes in L1 metrics, the 5-7 health indicators of a product. Besides those performance metrics, the L2 list includes funnel conversion at each step, feature-level usage and adoption, segment-specific breakdowns (by plan, company size, geography or user role), and content-specific engagement, meaning which features, pages or content types drive engagement.